`lead-triage`, the lead-scoring skill in Anthropic's Small Business plugin, lists three reference files. `reference/hubspot-scoring.md` holds HubSpot field names, scoring weights and ICP defaults, the settings that company fit is scored against. `reference/gotchas.md` covers edge cases: stale data, zero leads, pipeline disambiguation and customer contamination. `reference/examples/happy-path-triage.md` is a worked output for a 7-lead list, with a draft and a slot proposal.